`default` mode became the starting permission mode for certain `claude -p` and Agent SDK sessions in Claude Code 2.1.302. The change covers sessions that have no permission mode set, and it applies in three situations: on third-party providers, with telemetry off, or on a fresh install. Auto mode remains available in those situations, because passing this flag keeps it:

```
--permission-mode auto
```